**Q: I came across `BetaManagedAgentsUserToolResultEvent` while typing the Bedrock session events response. What does it represent, and does it apply to every environment?**

It's limited to one environment type. In the beta List Events (Amazon Bedrock) API reference for Managed Agents, `BetaManagedAgentsUserToolResultEvent` is described as the event a client sends to supply the result of an agent-toolset tool execution. It is valid only on `self_hosted` environments, where tools routed to the sandbox are executed by the client instead of by the server.

Read that alongside the Bedrock description of `agent.tool_result`, which says clients can send neither `agent.tool_result` nor `user.tool_result`. When you read events from `GET /anthropic/v1/sessions/{session_id}/events`, a built-in tool call's result can show up as either of those two types, so your code should handle both.